The 5-minute and 1-hour settings of Claude prompt caching were compared on Claude Sonnet 5.5 at different pause rates. At 1 paused turn in 20 they cost about the same, within run-to-run variation. At 1 in 10 the 5-minute setting was 54% more expensive. For models other than Claude Sonnet 5.5 and Claude Opus 5.5, prices place the break-even in a similar range, because every current model has identical cache-write multipliers and reads the cache for at most a tenth of its input price.